**How to archive, delete or update a Managed Agents session that has workflow runs**

This procedure applies to Claude Managed Agents (beta) sessions whose agent uses dynamic workflows. A workflow run is a piece of multi-thread work that the agent starts within the session. It stays open, whether running or paused, until it ends.

1. **Decide whether you still want the work.** An archive or delete sent while a run is open has two possible outcomes. The server might refuse it with a 400, whose `error.details.error_code` can be `"workflow_run_open"`, or it might accept it and end the run. Refusal is possible whatever status the session shows.
2. **Close the runs.** Send a `user.message` asking the agent to stop its runs, or wait for each run's `workflow_run.status_ended`. A paused run might not end by itself. It also might keep using up its lifetime and end with `timeout_error`. If it ends while paused, `status_ended` arrives with no `status_running` ahead of it, and the pause is over along with the run.
3. **Archive or delete once the session is `idle`.**
4. **To change the session's `agent`,** close the runs the same way. `sessions.update()` returns 400 with `workflow_run_open` as long as any run is open, paused or not. An interrupt doesn't help, since it ends no run.

If an archive was accepted with runs still open, each of them ends with `result.type: "stopped"`. The stream doesn't deliver their `workflow_run.status_ended` events or the `phase_ended` of a phase still open, so list the session's events to read them. An accepted delete produces no `workflow_run` event reporting the end of the runs.